**`repository_authentication_error` in Claude Managed Agents sessions**

`repository_authentication_error` appears as `error.type` on a `session.error` event in the Claude API's beta Managed Agents sessions. It covers two cases: the repository host rejected the credentials, or the host required credentials and received none. The session does not stop. It keeps running without the repository, and so the `retry_status` on this error always has the same value:

```json
"retry_status": { "type": "retrying" }
```